**`anthropic_beta_organization_webhook` and the signing secret**

`anthropic_beta_organization_webhook`, in the public beta Anthropic Terraform provider, represents an organization-owned webhook endpoint that receives signed requests. The signing secret is not one of its attributes, so Terraform does not store it. After the endpoint is created, the user regenerates the secret through the API, passing the resource's `id` in the path:

```
POST /v1/organizations/webhooks/{webhook_endpoint_id}/regenerate_signing_secret
```

The call returns a value, and the user stores it.